**From firefighting to planning: operational change at Zingage's customer agencies**

Zingage is an AI agent platform for home-based care, with Claude powering its reasoning layer, that automates the operational back office of home care agencies. Anthropic's customer case study on Zingage reports results in cost, revenue and capacity, and it identifies the change that customers describe most consistently as an operational one: agency teams stop firefighting and start planning.

The earlier working pattern explains the word "firefighting." Before Zingage, a caregiver calling out sick for a night shift meant that a manager woke up, checked the electronic medical record (EMR) by hand for replacements, phoned caregivers one by one and documented the process for Medicaid compliance.

Victor Hunt, Zingage's CEO, described what agency leaders can do once they are freed from that work: "The people running these agencies can redirect their energy toward growing the business and improving care quality rather than putting out fires." He added that "agencies can now run true 24/7 operations without burning out their teams."

Hunt also described an effect on Zingage itself. By his account, operating Claude in production, at scale and daily, has sharpened the company's own view of what good agentic AI looks like. Agentic AI here refers to agents that take action in production systems, such as updating records or committing caregivers to shifts. Hunt said that this learning "compounds over time in ways that are hard to overstate."